**`enforced_spend_limit_reached` and Linked billing**

`enforced_spend_limit_reached` is the Claude API error tied to your usage tier's monthly spend cap. Once your organization reaches that cap, the API refuses all of its requests. The refusal includes requests that bill a customer through Linked billing, the beta Claude Platform OAuth feature that charges usage to a customer's Claude organization. Usage that you bill to customers isn't counted toward the cap.